**Collecting everything attached to a claude.ai project**

Gathering all files and documents in a Claude Enterprise project takes a loop, because the Compliance API returns them a page at a time. Each response carries a `next_page` token, which goes into the next request as `page`, and the loop ends once `has_more` comes back `false`. Requests authenticate with a Compliance Access Key. In this cURL example, `PROJECT_ID` and `NEXT_PAGE` are shell variables holding the project's ID and the previous token:

```bash
curl --fail-with-body -sS -G \
  "https://api.anthropic.com/v1/compliance/apps/projects/$PROJECT_ID/attachments" \
  --data-urlencode "page=$NEXT_PAGE" \
  -H "x-api-key: $ANTHROPIC_COMPLIANCE_ACCESS_KEY" \
  -H "anthropic-version: 2026-10-21"
```

The endpoint being called is List project attachments.